**Rollout checklist: one streaming client for several clouds and Claude models**

A team that ships the same Messages API integration to more than one platform can confirm these points before launch.

- **Model coverage.** No model needs to be excluded, because message streaming is available on every Claude model.
- **Platform coverage.** Streaming through the Messages API is available on the Claude API, Amazon Bedrock, Claude Platform on AWS, Claude Models on Google Cloud (Anthropic managed), Claude Models on Google Cloud (Google managed) and Microsoft Foundry.
- **The `bedrock-runtime` endpoint.** Amazon Bedrock's `bedrock-runtime` endpoint also offers streaming for all models, but it does not stream plain server-sent events (SSE). A parser written for plain SSE should not be assumed to work against it.
- **A recovery branch per model generation.** Interrupted streams are recovered by capture-and-resume on both older and newer models: save what arrived, send a continuation request, and stream the rest. The branch belongs in the continuation request alone. For Claude 4.5 and earlier, such as `claude-haiku-4-5-20251001`, the partial response opens a new assistant message. For Claude 4.6 and later, such as `claude-opus-4-6` or `claude-opus-5-6`, it goes into a user message that instructs the model to continue.
- **An exemption from that branch.** Requests with structured outputs or strict tools skip it. After an interruption, their partial output is discarded and the request is re-sent.
- **Workloads that need no stream.** Review scheduled jobs, such as an overnight pass over a product catalog. When real-time responses are not needed, batch processing handles large volumes of requests asynchronously and is the alternative to streaming.